Rolling funds, subscriptions, vehicles, assets and partners each lend their name to a tool, and a sixth tool is called `get_me`:

```
get_me
get_rolling_fund
get_subscription
get_vehicle
list_assets
list_partners
```

These six sit alongside two document tools and a set of paired get and list tools, such as `get_close` and `list_closes`, in the tool list of the AngelList plugin for Claude, which is aimed at fund managers.